**The file watcher and hook edits in Claude Code**

The file watcher is how Claude Code notices changes to settings files, and hook edits are normally picked up automatically. If an edited hook hasn't appeared in the `/hooks` menu after a few seconds, the file watcher may have missed the change. Restarting the Claude Code session forces a reload of the settings.